Port 7844, over both TCP and UDP, must be open outbound to `198.41.192.0/19` and `2606:4700:a0::/44`, the tunnel edge that the cloudflared connector reaches at runtime. Provisioning and token rotation use a different path: the setup component calls `api.anthropic.com` on 443 TCP. At runtime Anthropic's proxy also needs to reach your upstream Model Context Protocol servers on whichever ports you configured. These paths are the network requirements for MCP tunnels on Claude Platform, a research preview.